Two chores stand between a documentation-linting agent and its first real job: fetching the project's code into the container, and routing the tools' outbound traffic through the company's gateway. The developer assumes that he must script both himself.

The release archive of the self-hosted Claude Managed Agents server already includes both scripts, and a custom sandbox image needs them. `image-build/with-repositories.sh` clones one session's repositories. `image-build/with-egress.sh` points the session's tools at the egress gateway, if the server runs one.

Copy each script to its fixed path and make both executable:

```dockerfile
COPY image-build/with-repositories.sh /usr/local/bin/cma-with-repositories
COPY image-build/with-egress.sh /usr/local/bin/cma-with-egress
RUN chmod +x /usr/local/bin/cma-with-repositories /usr/local/bin/cma-with-egress
```

Both run before the worker (the process that executes the agent's tools) starts. Put them in front of its command, as in `cma-with-egress cma-with-repositories ant beta:worker run ...`, unless the image runs the archive's `kubernetes/sandbox/worker.sh`.